A secondary-school teacher wants help preparing lessons but has little time to check everything. He would like a rule of thumb for which subjects an AI model is likely to handle well from memory alone.

The Knowledge lesson of Claude Academy's AI Capabilities and Limitations course calls this territory the capability zone. It covers topics that meet three conditions in the training data: they appeared frequently, they appeared recently, and they appeared consistently. "Recently" means recent within the training period, not recent on today's calendar, because the model's knowledge stops at its knowledge cutoff.

He can run each lesson topic through those three conditions. Photosynthesis and the Pythagorean theorem are widely written about and described consistently, so they fit. A curriculum change announced last month may fall after the cutoff, so he should paste in that document himself.